**Issuer URL, token endpoint, scope names and client ID**

The exact issuer URL, the token endpoint, the scope names, and any client ID are the details that an authorization server's administrator passes to the operator of a self-hosted Claude Managed Agents deployment, so that the deployment can trade workload authorization grants for access tokens. One disclosure goes with them: whether a service on those ports or on the MCP server's ports trusts the deployment's network. An admin API is an example of such a service.